The reach of an Enterprise Admin API key, meaning the set of Claude Enterprise organizations it can act on, usually comes down to where it was created. Most scopes act on that one organization and no other. Three categories can go further: Compliance API scopes, the group scopes (`read:rbac_groups` and `write:rbac_groups`), and the audit scope (`read:org_audit`). Each of those categories has its own rules for how far it extends.